A user who asked for a color-coded, carefully designed Word document may look at the chat and find something plainer than expected. The design is not necessarily missing: downloading and opening the actual Word file reveals the complete formatting, colors and design elements, and it is also the way to edit the document. What appears inside the conversation is Claude's in-chat preview, which displays basic structure and leaves those elements out.